"Which workspaces does this account belong to, and can you add it to the new one?" Sam, the only engineer at a small publishing house, gets this question whenever a team opens another workspace in the company's Anthropic organization. He keeps the answer in a wiki table that drifts out of date.

The account in question is a service account, and the Anthropic TypeScript SDK manages its workspace memberships through the beta sub-resource `client.beta.organization.serviceAccounts.workspaces`. `list` sends GET /v1/organizations/service_accounts/{service_account_id}/workspaces and returns a `BetaServiceAccountWorkspaceMembersPageCursor`. `add` sends POST to the same path and returns a `BetaServiceAccountWorkspaceMember`. The service account ID comes first in both, then a params object.

```ts
const ws = client.beta.organization.serviceAccounts.workspaces;
const page = await ws.list(serviceAccountID, { ...listParams });
const member = await ws.add(serviceAccountID, { ...addParams });
```

`listParams` and `addParams` hold the request parameters, and `client` is the SDK client.